Every time a veterinary clinic chain adds a new AWS job that drafts appointment reminders with Claude, someone copies a secret into yet another environment. The developer would prefer that each job prove who it is with the AWS identity it already has.

Workload Identity Federation (WIF) does this. An AWS workload authenticates to the Claude API by exchanging an OIDC identity token that AWS has signed. The recommended way to obtain that token is the `GetWebIdentityToken` API of AWS STS, which works wherever the workload holds AWS credentials: Lambda, EC2, ECS, and EKS.

For the clinic, the steps are to enable outbound web identity federation on the AWS account, allow each job's IAM role to call `sts:GetWebIdentityToken`, and register the account's STS issuer URL, a service account, and a federation rule in the Claude Console.